Claude's Microsoft 365 connector searches every folder of your primary Outlook mailbox, and that includes the Archive folder. It doesn't search the Online Archive, also called the In-Place Archive, which is a separate mailbox. Messages that a retention policy has moved to the Online Archive therefore won't turn up in results. To use one of them, move it back into a folder in the primary mailbox, or open it in Outlook and paste its content into your chat.